**Telling Claude Tag its tone, scope and limits in one Slack channel**

A pilot team might want Claude in Slack to give brief answers that cite the dashboard used, accept only the team's reporting questions, pass anything about customer contracts to a human, and never touch production configs. Four ordinary sentences, one per rule, are enough to state all of that. Each covers one of the usual topics: tone, scope, what goes to a person, and what is off limits. In Claude Tag (Team and Enterprise plans), this standing text goes in Channel instructions on the channel's Configure page.